The initiating-coverage skill, Anthropic's five-task workflow for equity research initiation reports in the financial-services GitHub repository, defines a four-step protocol for a failed input verification. When prerequisites are missing, Claude is to stop the current task, identify which prerequisite task or tasks need to be completed, execute the missing task or tasks first, and return to the current task once its prerequisites are met.